**My understanding is that server-side fallback retries every refused request on another model. So how did a refusal reach my code with no retry at all?**

That understanding is too broad. Server-side fallback on the Claude API retries declined requests on another model, but it excludes certain refusal categories and never retries those. A request refused under an excluded category returns to you as a refusal, with `stop_reason` set to `refusal`, even when fallback is set up properly.

Read `stop_details.category` on the response and check whether that category is one that server-side fallback excludes. Retry on another model yourself only if the category allows it. Keep refusal handling in your application after you turn on server-side fallback, since these responses still arrive.